A spring sale outro with a "Shop now" button is the sample project that one Claude marketplace listing uses to show template-based work. In the example, the user asks in plain language for the end-card template to be used to make the outro. Beginning from a built-in template like this is one of the uses listed for the Picsart Media Studio plugin.